**Pull criteria 1 to 3 of the internal-investigation skill**

The internal-investigation skill in Anthropic's claude-for-legal employment-legal plugin uses pull criteria to decide which documents in a batch are surfaced as potentially significant. Its first three are these. Criterion 1: the document contains the name of any party, meaning the complainant, the respondent, or a witness named in prior log entries. Criterion 2: a party authored or received it during the key conduct timeframe. Criterion 3: it contains keywords related to the allegation type. Those keywords are identified at intake and from prior log entries, and the list is updated as accounts introduce new terms.